**Message batches API in the Anthropic TypeScript SDK**

The message batches API was added to the Anthropic TypeScript SDK (anthropic-sdk-typescript) in version 0.29.0, released on 2024-10-08. Its delete endpoint was not part of that release. The message batch delete endpoint arrived separately in version 0.34.0, which was released on 2024-12-20 and listed that endpoint as its one feature.